To compare agent-team runs in a spreadsheet, an evaluation engineer at a logistics firm has been copying timings off the console by hand. He wants the duration, the helper count and the tool usage as data.

`run_team`, the function that runs a lead agent and its helpers in the Claude Cookbook notebook "Multi-agent teams under latency pressure and budgets" (Python, Messages API, September 18, 2026), already returns them in one dict:

```python
return {
    "answer": answer,
    "seconds": round(clock.elapsed),
    "helpers": len(helpers),
    "budget": budget,
    "tool_calls": total_calls(hub),
    "usage": {agent: dict(counts) for agent, counts in hub.usage.items()},
    "log": hub.log,
}
```

`answer` is the lead's final text, `seconds` is the rounded wall-clock time, and `helpers` is the number spawned. `budget` holds the latency budget, or `None` when there is none. `tool_calls` is the total, `usage` gives per-agent tool-call counts, and `log` is the run's full log.